# Client View and Component View in the Zoom Meeting SDK for Web: A Comparison

The Zoom Meeting SDK for Web embeds Zoom meetings in web applications, and it offers two integration options. The `zoom-meeting-sdk-web` skill, part of the partner-built Zoom plugin in the anthropics/knowledge-work-plugins repository on GitHub, marks the split between them as a "CRITICAL DIFFERENCE" and warns: "These are two completely different APIs with different patterns!"

| Aspect | Client View | Component View |
|---|---|---|
| Entry object | `ZoomMtg`, a global singleton | An instance from `ZoomMtgEmbedded.createClient()` |
| API style | Callbacks | Promises |
| Interface | Takes over the full page | Can be embedded in any container |
| Password parameter | `passWord` (capital W) | `password` (lowercase) |
| Events | `inMeetingServiceListener()` | `on()` and `off()` |

The first two rows shape how the code reads. A singleton is one shared object, so Client View code calls methods directly on `ZoomMtg` and passes `success` and `error` functions to learn the outcome. Component View code first creates a client instance and then awaits the Promises that its methods return.

The password row is the easiest to overlook, because the two names differ by the case of one letter:

```javascript
// Client View, in ZoomMtg.join()
passWord: 'meeting-password',

// Component View, in client.join()
password: 'meeting-password',
```

Event handling follows the same division. An application built on `ZoomMtg` listens through `inMeetingServiceListener()`, whereas an application built on the embedded client uses the pair `on()` and `off()`. Code written for one view therefore has to change its entry object, its control flow, its password spelling and its event calls before it fits the other.